**Exact, quoted `group` values for a shared provider**

Each `group` item in `roles` should be an exact, quoted value when a self-hosted Claude Managed Agents server trusts a provider that has one `issuer_url` for all its customers. Those entries alone keep outsiders out. List every allowed value of the claim named by `groups_claim`, use neither `*` nor `?`, delete all other `roles` entries, and don't set `default_role`.

```yaml
groups_claim: repository_owner_id
roles:
  - group: "<your repository_owner_id value>"
    role: user
```